While tidying configuration for a bike-share operator, an engineer spots a leftover Claude API key. The rebalancing agents run on a self-hosted Claude Managed Agents server that now sends model calls to Amazon Bedrock, and she wonders whether the key still does anything.

It doesn't. When `inference.provider`, the setting that selects where model calls go, has any value other than `anthropic`, the server needs no Claude API key. It ignores these three variables:

* `ANTHROPIC_API_KEY`
* `ANTHROPIC_AUTH_TOKEN`
* `ANTHROPIC_BASE_URL`

Under `bedrock`, the server authenticates with the operator's AWS credential, so the old key goes unused. The same holds for `vertex`, `foundry`, and `gateway`, with a single exception: if the server calls a model gateway and has been told to read the gateway's key from one of those variables, that variable is used.